**One organization visible per token when publishing MCP servers**

An Owner of two GitHub organizations who logs in to the official MCP (Model Context Protocol) Registry with `mcp-publisher login github --token <YOUR_TOKEN>` may find that only one of them is visible to the registry. That happens when the token has exactly one resource owner and sees nothing beyond the organization chosen at its creation. This single-owner binding is a property of fine-grained Personal Access Tokens. The registry itself is still in preview.